A warning went off overnight in a commercial greenhouse, and Devon, the technician on the morning shift, has to work out what happened. The greenhouse equipment is managed through IronFlock. Devon wonders whether Claude can help him look at the warning, the equipment involved and the record of events, or whether it reaches only one of those things.

The IronFlock plugin in the Claude marketplace covers all three. Its listing names five kinds of IronFlock material that users can work with: devices, apps, alarms, logs and project data. Devon's warning falls under alarms, the equipment under devices, and the record of events under logs. Apps and project data are also within the plugin's scope if his question leads there. To get this access, he uses the plugin to connect Claude to IronFlock in the cloud, signing in through the browser.